Four tools whose names start with `ZohoMCP_` appear together on one Claude marketplace page: `ZohoMCP_listTools`, `ZohoMCP_getSchema`, `ZohoMCP_getFeatures` and `ZohoMCP_executeTool`. They make up the tool list of the Zoho Solo MCP connector, also known as the Zoho Solo MCP Server, the listing that lets AI assistants handle everyday business operations through natural language.